**Alert rule on "Failed last check": does it cover retired buckets too?**

*We watch for that label on all our Enterprise Frontier Safeguards storage, including buckets we've moved workspaces off.*

It misses them. A customer-owned bucket that a workspace used before and none uses now is **Draining**, and Enterprise Frontier Safeguards (EFS, in beta) keeps that label even when the bucket fails Anthropic's daily check. It doesn't flip to **Failed last check**.

Two other signals remain. Anthropic usually sends an email about a failed check, Draining buckets included. For Amazon S3, the Admin API's `status` object for a `draining` bucket also carries `healthy` (whether the latest check passed) and `last_checked_at` (when it ran). An inconclusive daily check leaves both fields unchanged, so don't depend on them alone.